A scheduled task that is on protects a Cowork project's chats and tasks from deletion under the retention period that an organization can set when it deploys Claude Desktop with its own model provider. The protection doesn't hold if the organization has turned off scheduled tasks. A reminder still to come in one of the project's tasks or threads has the same effect. The scheduled task's own past runs are removed one by one as they age, unless the project coordinator is on and can run on your computer.